Two proposals sit on a clinic network administrator's desk. One is an eye-catching AI demonstration, and the other would ease a tedious reporting chore that her staff complain about every month.

Advice from Kristy Crabtree, Global Lead of Technology for Programs at the International Rescue Committee (IRC), points toward the second. In a Q&A with Anthropic, she suggested that organizations think beyond "the immediately shiny thing" and consider what is annoying and painful for staff to do. Her reason was that this allows staff to do more of the work they want to do. The IRC's Burkina Faso pilot addressed that kind of burden: staff manually transfer numbers from paper registers to Excel and lack time to make visualizations for each site, so the IRC used Claude to build an offline dashboard template.